After a cron-triggered run of a Claude Managed Agents agent finishes, its transcript does not go away by itself. A session is a stateful resource, and what it recorded persists until you remove it. Scheduled deployments (beta), the feature that launches these runs, are listed as not eligible for zero data retention, abbreviated ZDR. Self-hosted Managed Agents under Legacy ZDR are the only case exempt from that rule.